**Our AWS account enabled data retention a while back for a different model on Amazon Bedrock. Does that have any bearing on Claude Opus 5.6?**

It can. On Amazon Bedrock, retention that your account has already turned on for another model can also apply to Claude Opus 5.6. The model requires 30-day data retention unless your organization is eligible to use it with zero data retention (ZDR). That requirement applies on cloud platforms as well as on the Claude API, and on a cloud platform you might need to turn retention on. Before switching, look at how data retention works on Amazon Bedrock, including who can use Claude Opus 5.6 in AWS GovCloud (US).